Malik, a platform lead, lets Claude Code delegate to helper agents during long migrations, often with the session running in the background. His concern is that a helper might slip past the boundary that keeps the parent session out of the main checkout.

Those helpers are subagents, and Claude Code's worktree isolation extends to them. When a session is isolated in a git worktree (a separate working directory with its own branch), every subagent Claude spawns from it is held to the same checks on file edits, command working directories and git redirects. Subagents running in their own worktree carry those checks too. Enforcement is identical for interactive sessions and sessions started in the background.

The protected scope is the repository Claude Code was launched from. If that is a linked worktree, the checks also cover the main checkout it is linked from.